**If I use Claude Cowork for cloud cost analysis, does it just get into all our systems on its own?**

No, it doesn't. For the cloud cost anomaly workflow in Claude Cowork, you add a connector, meaning a link between Claude and one of your tools, for every tool you want Claude to work with. The workflow uses Snowflake and Datadog, with GitHub as an optional third. Permissions and access remain under your control. The reason to connect them is that Claude is more capable when it works directly with your systems, for example by querying cost tables in the warehouse or matching a spike to a deploy.